**Built-in servers are versioned with Claude Desktop**

Each built-in server, an MCP server bundled inside Claude Desktop on third-party (3P) deployments, requires a Claude Desktop version that includes it. On an older version, three things happen. The server does not appear in the **Add server** menu, **Test this connection** reports that the server is not included, and a deployed `managedMcpServers` entry for it is dropped. Upgrading Claude Desktop fixes the problem.